# Worked example: reading an Unpause Deployment response

An operator has unpaused a Managed Agents deployment through the Claude API's beta Unpause Deployment endpoint. The 200 response is a `BetaManagedAgentsDeployment` object, shown here in part:

```json
{
  "agent": {"id": "agent_011CZkYpogX7uDKUyvBTophP", "type": "agent", "version": 1},
  "paused_reason": null,
  "schedule": {
    "expression": "0 9 * * 1-5",
    "timezone": "America/Los_Angeles",
    "type": "cron",
    "last_run_at": "2026-03-16T16:00:09Z",
    "upcoming_runs_at": ["2026-03-17T16:00:00Z", "2026-03-18T16:00:00Z"]
  },
  "status": "active",
  "type": "deployment",
  "budget": {"max_list_cost": {"amount": "2500", "currency": "USD"}, "type": "limit"}
}
```

Four questions can be answered from these fields.

**What state is the deployment in?** The object has `"type": "deployment"`, its `status` is `"active"`, and `paused_reason` is null.

**Which agent does it bind?** The `agent` field is a reference made of an ID and a version. Here it names version 1 of `agent_011CZkYpogX7uDKUyvBTophP`.

**When did it run, and when does it run next?** The schedule is of type `cron`. The expression `0 9 * * 1-5` in the `America/Los_Angeles` timezone means 9:00 each weekday morning. According to `last_run_at`, the latest run was at 16:00:09 UTC on March 16, 2026. The `upcoming_runs_at` array lists 16:00 UTC on March 17 and March 18, which is 9:00 in Los Angeles on those dates.

**What is the budget?** The budget has type `limit`, with a `max_list_cost` in USD. A Managed Agents budget amount is a string in cents, so dividing 2500 by 100 gives $25.